For a hard problem, a Rust application may want adaptive thinking and high effort in the same Claude API call. Models differ in which thinking and effort settings they accept, so the combination should be checked against the chosen model. The beta Rust SDK expresses it by passing a `ThinkingConfigAdaptive` to `thinking()` and an `OutputConfig` to `output_config()`:

```rust
let params = params
    .thinking(ThinkingConfigAdaptive::new().display(ThinkingDisplayMode::Summarized))
    .output_config(OutputConfig::new().effort(EffortLevel::High));
let message = client.messages().create(params).await?;
```